**Rerunning after `axt-verify` exits `3`**

`axt-verify` returns `3` when a check of the Access Transparency transparency log (beta) could not be completed, and the response is to run it again. With the `run` command, anything verified before the interruption is already in the state file. Causes include network errors, rate limiting, or server errors that lasted longer than the retries, an unexpected response, and a state file or `--save` file that could not be written.